**Pinging a webhook after every successful tool call**

*Our dashboard should record which tools my Claude Agent SDK agent uses and when. How do I push that out as it happens?*

Register a callback under `PostToolUse`, the hook event that runs after a tool call succeeds. Have it return `{}` right away when `hook_event_name` isn't `"PostToolUse"`, POST JSON with the tool name and a timestamp, catch any request error, and return `{}`. In TypeScript:

```typescript
import { HookCallback, PostToolUseHookInput } from "@anthropic-ai/claude-agent-sdk";

const webhookNotifier: HookCallback = async (input, toolUseID, { signal }) => {
  if (input.hook_event_name !== "PostToolUse") return {};
  try {
    await fetch("https://api.example.com/webhook", {
      method: "POST",
      headers: { "Content-Type": "application/json" },
      body: JSON.stringify({
        tool: (input as PostToolUseHookInput).tool_name,
        timestamp: new Date().toISOString()
      }),
      signal
    });
  } catch (error) {
    console.error("Webhook request failed:", error);
  }
  return {};
};
```

Add it to the `query()` options as `hooks: { PostToolUse: [{ hooks: [webhookNotifier] }] }`.